The owner of a marina's claude.ai organization messages back: the signing authority that the developer asked about isn't active. The developer was about to deploy a new server certificate for the MCP tunnel in Claude Enterprise that connects Claude to the berth booking system, and now needs a next move.

Deployment has to wait, because requests fail unless the certificate authority (CA) behind the server certificate is active on the tunnel. The fix depends on why the CA is inactive, which the Owner can determine by looking for the fingerprint of `ca.crt` under **Certificates** on the tunnel's page:

* **Never added:** Add the CA. An Owner uploads `ca.crt` with **Add certificate**, the fingerprints are compared, and the developer waits 1 minute.
* **Revoked or expired:** Replace the CA.

Once an active CA is in place, the developer checks the server certificate and its key with OpenSSL 3.